**Do I have to deny our gateway aliases separately?**

*Our `inferenceModels` list in Claude Desktop on third-party (3P) uses aliases like the one below. If I deny Sonnet, can users still reach it through the alias?*

```json
{
  "name": "acme-claude-sonnet",
  "behavesAs": "claude-sonnet-5"
}
```

Not through this entry. `behavesAs` names the Claude model behind an ID that Claude Desktop can't identify. When a `deniedModels` entry turns off a Claude model, it also turns off every ID in `inferenceModels` whose `behavesAs` points at that model. Putting `sonnet` in `deniedModels` therefore switches off `acme-claude-sonnet` along with Claude Sonnet 5 itself.